**Configuring or removing a Claude Code plugin from VS Code**

A plugin in the Claude Code VS Code extension is configured or uninstalled from its row in the `/plugins` list. One design handles these tasks with icons, where the gear configures the plugin and the trash icon uninstalls it. The other puts both under **More actions**, as **Configure options** and **Uninstall**. Icons are the controls when the **New Look** setting (`claudeCode.newLook`) is off, and the **More actions** route applies when it is on.